**Q: Writing the normaliser for a string-comparison grader in a Claude eval. Checklist of cosmetic differences to cover?**

For an exact-match or substring grader, these are the surface differences that can get a correct answer marked wrong:

- whitespace
- casing
- number form, such as `4` versus `4.0`
- markdown fences around the answer
- units attached to a value
- thousands separators
- a sentence wrapped around the answer

Apply the normalisation to both sides, the model's output and your expected string. Where normalising is awkward, accept a small set of equivalent forms for that case. Left unhandled, these differences mean the grader rejects outputs for formatting when the substance is right.